Count the clusters and hosts that ran with the leaked connect token of a Claude Enterprise MCP tunnel, because each of them needs a new token. If four hosts used it, four tokens get made. Deploying them is the engineer's work, and they reach the engineer by way of your secrets manager. Creating and sending them is up to an Owner or Primary Owner, who does so under **Connect tokens** on the tunnel's page in claude.ai.